A software vendor sells a document search product to customers who each want Claude reached through their own cloud provider. The vendor's .NET developers need to know which library to install for each deployment.

The Anthropic C# SDK supports cloud platforms through separate NuGet packages, one per platform:

| Platform | NuGet package |
| --- | --- |
| Claude Models on Google Cloud (Google managed) | `Anthropic.Vertex` |
| Claude Models on Google Cloud (Anthropic managed) | `Anthropic.GoogleCloud` |
| Amazon Bedrock | `Anthropic.Bedrock` |
| Claude Platform on AWS | `Anthropic.Aws` |
| Microsoft Foundry | `Anthropic.Foundry` |

Two pairs are easy to confuse. On Google Cloud, the package depends on who manages the offering. On AWS, Amazon Bedrock and Claude Platform on AWS are different platforms with different packages. Claude Platform on AWS support in `Anthropic.Aws` is available in beta, and the client in `Anthropic.GoogleCloud` is also in beta.